It is Lena's first week as a mobile developer, and her team uses Claude Code through the company's Google Cloud account. She asks whether she should create a personal account, buy a plan, or request a key from someone.

None of that is needed, because her employer runs Claude apps gateway, a self-hosted service between Claude Code and the model provider. Developers connect from their own laptops with one browser sign-in, using their corporate work account. They need no claude.ai account, API key, or subscription, since model requests go through the gateway using the organization's upstream credential.

Once IT has put the gateway URL in her managed settings, Lena runs `/login` in Claude Code v2.1.195 or later, presses Enter on the **Cloud gateway** screen, and signs in. Claude Code uses one sign-in at a time, so this takes the place of a Claude for Teams or Enterprise login.